**I'm planning a fixed-width string column for Claude resumption tokens, since they're presumably short IDs. What length should I pick?**

Don't pick one, because the token has no fixed size. In Resumable Messages (beta, header `resumption-2026-10-08`), the resumption token is what a follow-up request sends to continue a stopped turn, and it grows with the incomplete block. Avoid storing it in a database column with a size limit, and avoid putting it in a size-limited header too.

Its size also matters when you send it back: the token counts toward the request size limit. On a cloud platform that supports the feature, the limit in question is that platform's own request size limit.